`remote-http-scaffold.md` is a reference file belonging to the `build-mcp-server` skill, which ships in the mcp-server-dev plugin of the anthropics/claude-plugins-official GitHub repository. It contains minimal working MCP servers that are reached remotely over the streamable-HTTP transport, written in two recommended frameworks: the TypeScript SDK (`@modelcontextprotocol/sdk`) and FastMCP 3.x for Python. Its advice to developers is short: "Start here, then add tools."